Marek built a small exchange service for his infrastructure team: a Claude Code session sends its token, and the service returns database credentials. To save time, he looks up the person who started the session and hands back that person's full permissions. For a senior administrator, that includes dropping production tables.

This design grants too much. In a Claude Code self-hosted environment (public beta, Team and Enterprise plans), the session's signed JWT sits in the `CLAUDE_CODE_SESSION_ACCESS_TOKEN` environment variable. Any code Claude runs can read and present it, as can any tool or MCP server that the session starts, and a valid token doesn't reveal which process on the runner host sent it.

Marek should therefore scope credentials derived from the token to what a single coding session should be able to do, not to everything the session's creator can do.